**I'm drafting with the clinical-trial-protocol skill's NIH/FDA template. Does the sample rescue medicine wording say rescue drugs should be given right after the study intervention?**

No. The example text for Section 6.5.1 Rescue Medicine says that rescue medication use should be delayed, if possible, for at least `<insert timeframe>` after the study intervention is administered, even though its use is allowable. You fill in the timeframe. Other placeholders cover whether the site `<will/will not>` supply the rescue medication, whether it is `<provided by the sponsor/obtained locally>`, and which named medications may be used. The example also requires a record of the date and time of administration, along with the name and dosage regimen of the rescue medication.